**Outgrowing current capacity before tax season**

Ahead of its busiest weeks, a bookkeeping tool that categorizes receipts needs more throughput from Claude Models on Google Cloud (Anthropic managed), the Claude API run by Anthropic and reached through a Google Cloud project. The developer planned to email around for help, but the Claude Console has a form for this:

1. On the **Rate limits** page, click **Request higher limits**.
2. Fill in every field. Rough estimates are fine for the numbers.
3. Click **Send request**.

Anthropic Support reviews the request and replies to the contact email entered. An organization can send one request every 24 hours, so it helps to include every model that needs more capacity the first time.

The form is unavailable to organizations with HIPAA readiness enabled, a zero data retention (ZDR) arrangement, or customer-managed encryption keys (CMEK) turned on. Those organizations contact their Anthropic account representative or sales.